**Delete Skill Version (Claude API)**

Delete Skill Version is the Claude API endpoint that deletes one version of a skill. It uses the HTTP `DELETE` method, and the URL path carries two values: the identifier of the skill and the identifier of the version to remove.

```
DELETE /v1/skills/{skill_id}/versions/{version}
```

Both `skill_id` and `version` are string path parameters. On success, the endpoint returns a `DeletedSkillVersion` object that reports the ID of the version that was deleted.